A small charity bought Office outright years ago, and its treasurer still runs Excel 2019 on the office PC. She wants Claude's help with the annual budget without leaving the spreadsheet, and she wonders whether her Android phone could stand in if the PC cannot.

Neither will work. The Claude for Excel add-in does not run on Excel 2016 or Excel 2019 with a perpetual or volume license, and it does not run on Excel on Android.

The supported choices are Excel on the web, Excel on Windows with a Microsoft 365 subscription (build 16.0.13127.20296 or later), and Excel on Mac (version 16.46 or later, build 21011600 or later, with macOS 13.3 or later). She also needs a Pro, Max, Team or Enterprise plan, and signs in to the add-in with her Claude account.